At the end of a busy month, Tomasz, a freelance translator, has lost track of his trading. He wants to see what he holds, which orders are still open, what happened to older ones, and the details of one order in particular.

His account is on Revolut X, and the Revolut X plugin for Claude, made by Revolut LTD., lets users check balances and view orders through natural language. Its account and order tools are these:

```
get_balances
get_active_orders
get_historical_orders
get_order_fills
get_order_by_id
```

Each of Tomasz's questions lines up with a tool name. Holdings correspond to `get_balances`, open orders to `get_active_orders`, and past orders to `get_historical_orders`. A fill is the execution of an order, which is the subject of `get_order_fills`, while `get_order_by_id` is named for looking up a single order by its ID. The plugin is listed in the Claude marketplace.